`getChatbotToken()` is the function in `utils/auth.js` that obtains an access token in the chatbot example of the Zoom plugin, a partner-built Claude plugin in anthropics/knowledge-work-plugins. It uses the OAuth client_credentials flow: the client ID and secret are joined by a colon, base64-encoded, and sent in a Basic authorization header. The function returns `access_token` from the JSON response.

```javascript
const credentials = Buffer.from(
  `${process.env.ZOOM_CLIENT_ID}:${process.env.ZOOM_CLIENT_SECRET}`
).toString('base64');

const response = await fetch('https://zoom.us/oauth/token', {
  method: 'POST',
  headers: {
    'Authorization': `Basic ${credentials}`,
    'Content-Type': 'application/x-www-form-urlencoded',
  },
  body: 'grant_type=client_credentials'
});
```